**Asking for a file again and getting a note instead of the text**

Ingrid writes technical manuals and keeps them in a repository. Late in a long Claude Code session, she asked Claude to open the style guide again. The result was a short note saying that the file had not changed, and no text came with it.

That note came from the Read tool, which Claude Code uses to read files. The tool had a stub, "file unchanged since your last Read", for repeat reads of an unchanged file. Claude Code 2.1.317 (November 3, 2026) removed the stub, so reading an unchanged file again returns its content.

Ingrid runs `claude --version` to see which release she has installed. On 2.1.317 or later, a second read of her untouched style guide brings back the file's content.